**Does the bio-research plugin's Intuition Pumps skill come with a set of guiding rules for choosing a scientific problem? What are they called?**

Yes. The Intuition Pumps skill, which helps scientists generate research ideas within Anthropic's bio-research plugin, lists seven items under the heading "Key Principles to Remember":

1. Reversal of Polarity
2. Comparison Shopping
3. Fix One Parameter at a Time
4. Think in Ensembles
5. Balance Logic and Technology
6. Systematic Over One-Off
7. Dynamic Over Static

These principles are distinct from the intuition pumps themselves, which are the prompts Claude uses to spark ideas, and from the common traps that the skill warns against when ideas are being evaluated.